# Troubleshooting: a Claude Code mod's command gets no answer

**Symptom.** You run a command that your Claude Code mod added, and you see `no command.run hook answered it`, or a reply like this one:

```
first-mod registered /tally but no answer came back
```

The command exists, but nothing produced an answer. A mod answers its commands with a `command.run` hook, and there are two groups of causes.

**Cause 1: no hook answered.** Check three things in the hooks module:

- The module may have no `command.run` hook.
- The hook's filter may name a different command from the one you ran.
- The hook may have returned `next(e)`.

**Cause 2: Claude Code skipped the hook.** A hook is skipped when it throws, exceeds its time limit, or returns a result of the wrong shape. Passing `focus: false` to `$.ui.open` is one way to end up here.

**Finding the reason.** When the module already has a `command.run` hook for the command, search for a `hook skipped` line that names `command.run`. Such a line names the mod and the event, then puts the reason after `hook skipped:`. For comparison, a skipped `tool.call` hook reads `first-mod: tool.call hook skipped: threw Error: boom`.

In an interactive session started with `--plugin-dir`, look for a dim line in the transcript. In a session running a mod installed from a marketplace, start with `claude --debug` and read the debug log.

Running the command again won't repeat the line, because Claude Code shows it once per event and kind of failure until the mod reloads. The debug log is the exception, with a line for each occurrence. A mod test that runs the command is another route to the cause, since it fails with the same reason.